# Lab exercise: tracking seedling growth with Claude Opus 5.6 in Python

In this exercise you send two greenhouse photos, taken a week apart, to Claude Opus 5.6 through the Anthropic Python SDK and ask what changed. Images that share a request are analyzed jointly, so one call covers the comparison.

**Step 1: check the files.** Claude reads JPEG, PNG, GIF and WebP, declared as `image/jpeg`, `image/png`, `image/gif` and `image/webp`. A time-lapse GIF is no shortcut, because animation is unsupported and only the opening frame is used.

**Step 2: build one `user` message.** Alternate a label and an `image` block, then end with the question.

```python
import base64
import anthropic

def encode(path):
    with open(path, "rb") as f:
        return base64.b64encode(f.read()).decode()

image1_data = encode("week1.png")
image2_data = encode("week2.png")

client = anthropic.Anthropic()
message = client.messages.create(
    model="claude-opus-5-6",
    max_tokens=1024,
    messages=[{
        "role": "user",
        "content": [
            {"type": "text", "text": "Image 1:"},
            {"type": "image", "source": {"type": "base64", "media_type": "image/png", "data": image1_data}},
            {"type": "text", "text": "Image 2:"},
            {"type": "image", "source": {"type": "base64", "media_type": "image/png", "data": image2_data}},
            {"type": "text", "text": "Which trays grew most between Image 1 and Image 2?"},
        ],
    }],
)
print(message)
```

**Step 3: predict the input size.** Each 28×28-pixel patch is one visual token, and the count is `⌈width / 28⌉ × ⌈height / 28⌉`. A 1000x1000 px photo gives 36 × 36 = 1,296 tokens, a 200x200 px thumbnail gives 8 × 8 = 64, and 1092x1092 px gives 39 × 39 = 1,521. No Claude model resizes images of these three sizes.

**Step 4: continue the conversation.** Add the week-three photo in a later `user` turn, labeled `Image 3:`. Claude Opus 5.6 still has access to the photos from earlier turns, so the new turn's content can mention Image 1 by name without carrying it again.